`block_binding: Extra inputs are not permitted` closes the message of a Claude API 400 `invalid_request_error`. The API returns it when a request contains `thinking.block_binding`, the beta field for handling thinking blocks that fail the prefix check, but lacks the `thinking-binding-controls-2026-08-01` beta header.

```text
block_binding: Extra inputs are not permitted
```

Three fixes are available: include the beta header, turn thinking on, or delete the `block_binding` field from the request.